Users of a legal-citation checker written in Python stare at a blank panel for most of a minute while Claude looks up cases and drafts notes. The developer likes that the Anthropic Python SDK's tool runner handles the call-a-tool-then-continue loop, and assumes that live output means giving it up.

The tool runner, which lives in the SDK's beta namespace, can stream. Pass `stream=True` to `client.beta.messages.tool_runner(...)`. Every iteration of the runner then yields a stream for one turn, and the code consumes that stream event by event. When the turn's events are done, `get_final_message()` on the same stream returns the accumulated message for that turn.

```python
runner = client.beta.messages.tool_runner(..., stream=True)  # ... = your other arguments

for stream in runner:
    for event in stream:
        if event.type == "text":
            print(event.text, end="", flush=True)
    message = stream.get_final_message()
```

The outer loop moves through turns, and the inner loop moves through events.